**Q: What do I actually gain by requesting the admin version of Zoom's TSP read scope instead of the plain one?**

One additional API. According to the classic OAuth scope reference in the Zoom plugin from Anthropic's knowledge-work-plugins repository, `tsp:read` is described as "View your TSP account info" and is associated with two APIs: "List user's TSP accounts" and "Get a user's TSP account". The admin scope, `tsp:read:admin`, is described as "View TSP info". It has those same two APIs and adds "Get account's TSP information". So the listed difference between the two is that account-level lookup, which appears under `tsp:read:admin` and not under `tsp:read`.